**Questions IT administrators ask about Claude Desktop with Claude for Government**

*Which version of Claude Desktop should we deploy?*
Version 3.1623.4 or later. Check as well that each device meets the Claude Desktop system requirements, which cover macOS and Windows devices.

*We want to change model access or post a banner message. Do we have to touch every device?*
No. After a device holds the bootstrap address, the setting that points Claude Desktop to Claude for Government, the rest is managed centrally. Available products and features, model access, connectors, usage limits and the banner message are controlled on the tenant and organization configuration pages in the Claude for Government portal, and they reach each user at sign-in.

*Anthropic gave our agency a custom host. Is it the only Claude for Government host to allow?*
It is not. The standard Claude for Government host must also be reachable, from Claude Desktop and from the browser. Ask your Anthropic representative for its name.

*Why does Claude Desktop contact `www.google.com` and `www.claudeusercontent.com`?*
Both are among the hosts under Non-essential services in Required egress paths, the list of hosts that Claude Desktop reaches. The app uses that group for connector icons, for the artifact preview frame, and for the interactive widgets that some connectors show.

*What happens if we block that non-essential group?*
Claude Desktop continues to run. Users will not see the icons, the previews or the widgets.